An HTTP endpoint written in Rust that receives notifications from Claude Managed Agents (beta) needs a trustworthy event out of each request. One SDK call supplies it: the signature and timestamp of the delivery are checked, and the return value is the event, already parsed. Give that call the body as it arrived, not a version that your web framework has deserialized.

```rust
// body: the raw request body; headers: the request headers
let delivery = client.beta().webhooks().verify(&body, &headers)?;
```

The method is `client.beta().webhooks().verify`.